**Q: Need my Python code to run on every user message before the model gets it. Claude Agent SDK. Options?**

Use a `UserPromptSubmit` hook. A hook is a Python callback that the Claude Agent SDK fires automatically on a lifecycle event, with no decision by the model. `UserPromptSubmit` fires every time a user message is about to be sent to the model. Register it through the `hooks` option of `ClaudeAgentOptions`, keyed by the event name:

```python
hooks = {"UserPromptSubmit": [memory_hook]}
```

That line comes from the Agent SDK workshop demo, where `memory_hook` reads the saved memories in `memory_store.json`. The demo writes its hook as an async function wrapped in `HookMatcher`.